# Two idle states that block a message

In Claude Managed Agents (beta), an agent with dynamic workflows starts runs, multi-phase jobs whose threads work inside the session. Once a client has sent `user.interrupt`, those runs might wait for a `user.message` asking the agent to continue them. Whether the session accepts that message depends on why it is `idle`.

| Session state | What a `user.message` gets | What clears it |
|---|---|---|
| `idle` with `requires_action` | 400 (usually accepted with async tools) | Answering the waiting tool calls |
| `idle` with `budget_reached` | 400 | Raising or removing the budget |

**`requires_action`** means that no thread is working and one is waiting on the client. A run thread's tool call can still be in that position after the interrupt, and the client has to respond to every such call. Cancelling counts as a response, and it takes one of two forms. A call that asks for confirmation is denied. An allowed custom tool call receives a result with `is_error` set to `true`, plus a text in `content` explaining why it was cancelled.

**`budget_reached`** is cleared through the session's budget, which has to be raised or removed before the agent can be asked either to continue or to stop its runs. A budget's amount is in cents, so "500" is $5.

With the block cleared, the message itself is ordinary text:

```text
Continue your workflow runs.
```